**Adding and listing service accounts with the Claude API**

Making a new service account, or listing the existing ones, starts with an OAuth access token scoped to `org:admin`, since Admin API keys are turned away on these calls. The token comes from a workload identity federation rule or from `ant auth login --scope org:admin`. A `POST` to `/v1/organizations/service_accounts` then creates the account, which the Claude API beta reference titles Create Service Account. A `GET` to `/v1/organizations/service_accounts` returns the list and is titled List Service Accounts.